**Most papers I read don't come with their data. Is Claude any help there?**

Rerunning a paper's analyses requires the data files, but Claude can still teach you which red flags are worth investigating when you have no access to raw data. These include methodological inconsistencies, suspiciously round numbers, and statistical choices that don't match the study design. A good moment to ask is right after Claude has verified a paper that did have data in Claude.ai, so the lesson builds on what was found:

```
Based on what we found here, teach me what warning signs I should look
for when reading other papers in my field. What patterns suggest I should
be skeptical, even when I can't verify the raw data?
```